Before a quarterly review, a finance controller named Hannah hears that the marketing team lets an AI assistant rework budgets. Her worry is simple: could a chat session move money or alter live ad campaigns?

The team uses the Lifesight connector for Claude, which links Claude to the Lifesight marketing measurement platform. With it, Claude can compare budget scenarios, forecast outcomes, create scratch optimizations and save named plans when someone requests that. Lifesight's listing states that these actions do not transfer money, make payments or change spending on advertising platforms.

So a marketer might ask Claude to compare two budget splits, forecast the result of each, and save the better one under a name. All of that is planning work. No payment is issued and the ad platforms keep spending as before.